**Combining the three reminder tools on the Claude API**

The three custom tools in the reminder project of Claude Academy's "Building with the Claude API" course are get the current date time, add duration to date time, and set a reminder. Each is a capability the developer builds for Claude to call, and they are meant to work together. Once all three exist, Claude can handle natural language requests like "remind me in a week" by combining them to calculate the exact time and set the reminder.